A fintech team has an inventory script in Python that counts its Claude Managed Agents sessions. After a port to Go, the count is much lower, though nothing was deleted.

The difference lies in how each Anthropic SDK exposes its auto-paginating iterator, the helper that follows the `next_page` cursor through a Managed Agents (beta) list. Every SDK has one. In Python and TypeScript, the list result is iterated directly:

```python
count = 0
for session in client.beta.sessions.list():
    count += 1
```

This loop continues across pages on its own. The other SDKs, Go among them, offer the iterator through a separate method, and iterating their plain list result returns only one page. The port looped over the plain result of `client.Beta.Sessions.List`, so it counted a single page. Switching to the Go SDK's separate auto-pagination method restores the full count.